**Q: My weather chatbot on Claude Opus 5.6 streams its answers, and users keep asking about today's conditions. What exactly goes in the request so Claude can check the web? Is it a separate endpoint?**

It's the same Messages API streaming request with one more entry in the `tools` array. That entry is the web search tool definition:

```json
{"type": "web_search_20250305", "name": "web_search", "max_uses": 5}
```

The `type` value is `web_search_20250305`, the `name` is `web_search`, and this example sets `max_uses` to 5. Send it with your usual parameters, for instance model `claude-opus-5-6` and `max_tokens` of 1024. Over raw HTTP, keep `"stream": true` in the request so the response arrives incrementally as server-sent events. In the Python SDK, pass the definition as `tools=[...]` to `client.messages.stream()`.